**Reading Claude for Government compliance events from oldest to newest**

To walk through Claude for Government Compliance API events chronologically, beginning with the earliest and moving forward page by page with `after_id`, a caller sends this parameter:

```
order=asc
```

That behavior arrived as a breaking change in release 2026.11.19.1. Earlier, the API paid no attention to the requested sort direction. A `400` response after that release can mean that the sort value was neither `asc` nor `desc`, because the release made the API reject every other value of `order`.